**We're keen to get going with AI at my company. Does Anthropic's enterprise guide say we should just launch some pilots and learn as we go?**

No, it puts an assessment first. Chapter 06 of Anthropic's Enterprise AI Transformation Guide, titled "Your AI transformation starts today," says that successful transformation begins with an accurate assessment of an organization's current capabilities and a clear understanding of the path forward. The chapter advises an honest evaluation of where the organization stands before it embarks on its first few pilots. For that purpose it supplies an organizational readiness assessment matrix, which rates readiness across critical dimensions and points to a transformation path based on the total score.